Take a review agent on the Claude API that normally calls tools to open files as it works. If the application can collect those files in advance and place them in one request, the job may qualify for the 50% batch discount. Collecting them first is necessary because a batched request cannot pause partway to run tools. The redesign also alters how the model reasons, so it is an architectural choice that works only sometimes. The constraint behind it is that batch requests are single-shot, with no mid-batch tool loop.